An outdated `axt-verify` release fails on entries it cannot rebuild. After the Access Transparency transparency log (beta) starts writing a leaf version unknown to that release, every event with that version is reported as a verification failure, with exit status `1`. This includes events that have none of the version's optional fields. Leaves of supported versions keep verifying. Running a release that rebuilds the version on the same `--state` file clears the failures, and the append-only check continues from where the last run ended.